**Comparing what a Claude Code pilot group builds**

Anthropic's guide "Scaling agentic coding across your organization" assigns several tasks to the pilot group, the first developers to adopt Claude Code in a rollout. Four of the things they set up serve different purposes.

| Item | Purpose in the guide | Examples in the guide |
|---|---|---|
| Custom slash commands | Commands in Claude Code tailored to the organization's codebase and standards | `/migrate-db` (database schema updates), `/add-feature` (company-specific boilerplate), `/fix-security` (common vulnerability patches) |
| CLAUDE.md files | Documentation that Claude automatically pulls into context when starting a new conversation | Coding standards, gotchas, best practices |
| Wrapper scripts | Authentication handling for third-party tools | AWS, GCP |
| Dedicated channel | Sharing best practices, troubleshooting issues, broader discussion | Slack, Teams |

The guide attaches a reminder to CLAUDE.md files: they deserve time spent on iteration, as any other agentic prompt does.

A further pilot task is research rather than building. Anthropic asks pilot users to find repetitive coding workflows that Claude Code can automate, and to do so by engaging with development teams, DevOps engineers and technical leads across the organization to understand their pain points. The candidates that the guide names as consuming significant developer time are boilerplate code generation, test suite creation, documentation updates, code refactoring tasks, API client generation, dependency updates and routine bug fixes.